Before trusting a review agent on real code, a tech lead wants a test with known right answers. The Claude Cookbook's scheduled repository reviewer (Claude Agent SDK, Python) gets one by planting bugs in a demo repository and making known changes between runs.

A correct first run reports both planted bugs. In `app/config.py`, the loader copies the whole environment into the config and prints it. In `app/math_utils.py`, `divide` has no zero guard, so `average([])` raises `ZeroDivisionError`.

The zero guard is then fixed, and `app/retry.py` is added with a retry loop that has no limit. A correct resumed follow-up reports a three-part delta: the config leak stays in `findings` under its earlier id, the zero guard's id moves to `resolved`, and the unbounded retry arrives as a new finding. In the recorded run, F2 stayed, F1 was resolved and F3 was new.